A developer splitting a car-maintenance tracker into modules moves all of the Claude code into a new target. The project already lists the Swift package for Claude, so he assumes that the new target can use its types with nothing further to set up.

Installing Claude for Foundation Models (beta, built with Xcode 27 beta) doesn't end with adding the package. The next step is to add `ClaudeForFoundationModels` to the dependencies of the target, which here is the new module. Then the Swift files import it next to Apple's framework:

```swift
import FoundationModels
import ClaudeForFoundationModels
```

The two imports work as a pair. `LanguageModelSession` is the Foundation Models API that runs the conversation, and `ClaudeLanguageModel` is the package's entry point that gets passed to the session.